Lab coordinator Aiko copies the same formatting guide for experiment summaries into each of her four Claude Projects, and she pastes it again whenever she opens an ordinary chat. The copying is necessary because context uploaded to a Project exists only in that Project.

A Claude skill removes the duplication. A skill is a packaged approach to a task, and once created it is available in any conversation: regular chats, chats inside Projects, and the rest of her work with Claude. It activates automatically when she references it, wherever she happens to be working.

Aiko describes the summary format to Claude once and has it build the skill. After that, asking for an experiment summary in any of the four Projects can load it. Skills are offered on Free, Pro, Max, Ultra, Team and Enterprise plans, with Code execution and file creation turned on.